Findings about hiring impact are expected to reach the Chief of Staff Agent, an example in Anthropic's claude-cookbooks repository, in stages rather than directly. The Chief of Staff gets them as subagent results from the Task tool, the tool through which it delegates work. The Task tool gets them from the Financial Analyst subagent, which generates a report before returning its findings. Underneath that report are analysis results produced by a Python script that the Financial Analyst executes, named `hiring_impact.py`.